**Cheaper in tokens: bundling a checker script in an Agent Skill, or letting Claude write the check each time?**

Bundling the script, by a wide margin. Running a script that ships inside an Agent Skill is far more efficient than having Claude generate equivalent code during the task.

Take `validate_form.py`. Claude executes it through bash, and the source never enters the context window. Tokens are consumed only by what the script prints, which might be "Validation passed" or a specific error message about what went wrong. A one-line result is all that lands in the conversation, however long the script itself is. For a check that your Skill repeats across many tasks, write it once as a file and have the `SKILL.md` instructions mention it.